A person who uploads a picture while asking for a Slack GIF may want that picture used directly, as in "animate this", or may want it treated only as inspiration, as in "make something like this". The wording of the request is what settles the question, and PIL, through `Image.open('file.png')`, is the tool for loading the file. Claude is given these instructions by the slack-gif-creator skill in Anthropic's anthropics/skills repository.